**Q: I have a vague idea of three jobs I'd like after college. Can Claude actually help me work out how to get there, or does it only polish resumes?**

Claude can build a full plan. Give it your resume, your career goals and links to the postings you're aiming for. It compares your resume against those roles and maps the skill gaps, a timeline, people to contact and specific next steps.

One example: a UC Berkeley sophomore pasted links to an Associate Product Manager role at a music streaming company, a Product Designer role at a design collaboration platform and a UX Researcher role at a travel platform, then asked Claude to analyze their resume against all three. Claude also brings knowledge of job markets and skill trends that postings alone don't make obvious.